# Migration notes: habits to change when an agent moves to Claude message threads

An agent without threads uploads its whole conversation on every Messages API request. With message threads (beta, header `message-threads-2026-08-12`), a create request stores the conversation, and continue requests send only new messages plus the previous response `id`. Some routines written for the first style need rework.

**Replacing old turns with a summary.** Code that rewrites the start of `messages` has no counterpart inside a thread, which is append-only. Compaction becomes a hand-off to a new thread that begins from a summary. Your code can produce the summary, or the API can write it once the conversation reaches a token threshold.

**Carrying on after a fallback answer.** Server-side fallback works with threads on the Claude API, but a turn written by a fallback model can't be continued. Send a new create request with the full conversation, the fallback response, and your next message, and keep the `server-side-fallback-2026-07-01` beta header on it. You have two versions to pick from: one with the same `model`, `fallbacks`, and parameters, and one that opens the thread on the fallback model.

**Assuming that every fallback model gets a try.** On a thread, the API passes over any fallback model for which it can't rebuild the conversation, and it reports no error. A Claude Opus 5.6 thread might skip Claude Opus 5.5, and a Claude Sonnet 5.6 thread might skip Claude Sonnet 5.5. Should the requested model refuse with no fallback left, the response is the refusal. Falling back to the skipped model takes a request with the full conversation and no `thread`.

The last two routines resend the full conversation, so the agent still needs its own copy.